**How to write trigger text for a Claude Code plugin agent**

These steps follow the triggering guide (triggering-examples.md) in the agent-development skill of Anthropic's plugin-dev plugin.

**1. Fill in the `description:` field.** The guide gives this template for the agent file's YAML frontmatter:

```
description: Use this agent when [conditions]. Typical triggers include [scenario 1 phrased as a prose noun phrase], [scenario 2], and [scenario 3]. See "When to invoke" in the agent body for worked scenarios.
```

**2. Add a `## When to invoke` heading to the body.** Under it, list two to four representative scenarios as prose bullets. Each bullet opens with a bold scenario name, then says what just happened or what the user wants and how the agent should respond.

**3. Name each scenario with a short noun phrase.** The bold lead identifies the situation type. "Pre-PR sanity check" and "PR updated with new logic" are among the guide's good names. "Normal usage" is rejected as not specific and "User needs help" as vague.

**4. Write the scenario body in third-person prose with no quoted utterances.** The guide's good example reads: "The user has just implemented a feature (often spanning several files) and asks whether everything looks good. Run a review of the recent diff and report findings." Do not use the transcript shape below, which mixes a turn-marker shape into the agent file:

```
user: "Can you check if everything looks good?"
assistant: "I'll use the reviewer agent..."
```

**5. Leave output format out of the scenario.** State the trigger condition only and refer to the place where the format is defined:

```markdown
- **Review.** The user asks for a review. Run the review and report findings as specified in the Output Format section.
```